**My homepage is `https://www.example.com`. When the Console asks me to prove my domain, does it mean `www.example.com` or `example.com`?**

It means `example.com`. For Sign in with Claude OAuth apps (beta), a domain is defined as a hostname without a leading `www.`, and an app's domain is taken from its homepage. A homepage at `https://www.example.com` therefore gives the app the domain `example.com`. You set the homepage in the **Prove your domain** checklist step or on the **Appearance** tab in the Claude Console. Keep domain and hostname apart, though: on a live app, adding or removing `www.` still changes the homepage's hostname, and that limits sign-in to test users until Anthropic approves it.